The PubMed plugin in the Claude marketplace shows "Verified" as its developer tier. The listing explains the label this way: "Verified plugins come from developers whose identity Anthropic has verified." As worded there, the verification applies to who the developer is. PubMed itself is described as an MCP server for searching biomedical literature and research articles.